**Emitting to a single known MCP subscription**

When a Model Context Protocol (MCP) server runs a separate upstream listener for each subscription, an incoming item's recipient is already known. The server can pass that subscription's ID along with the event, as the Python sketch below does for `slack.message`. SEP-3415 (Events Extension, 2026-10-05) lists this as one of two emit patterns in its non-normative SDK guidance, next to broadcast emit, which names no subscription. The by-ID pattern is called targeted emit.

```python
server.emit(Event(
    name="slack.message",
    data={"text": message.text, "channel": message.channel, ...}
), subscription_id=subscription_id)
```